**UKG Bryte: UKG workforce data inside Claude**

UKG Bryte is a plugin listed in the Claude marketplace. It brings an organization's UKG HR (human resources) and workforce data into Claude. Its listing sums up the purpose in one line: "Bring your UKG HR and workforce data into Claude: find people and org charts, check time-off balances, and request and track time off." Those tasks fall into two subjects, the people in an organization and their time off.

*People data.* For finding colleagues and seeing how an organization is arranged, UKG Bryte can read seven kinds of information from UKG. Four of them describe individuals: the employee directory, employment details, work locations and work email. The other three describe structure: reporting lines (who reports to whom), team rosters (the members of a team) and org charts (diagrams of an organization's structure). A user looking for a coworker's work email draws on the first group, and a user asking who sits on a given team draws on the second.

*Identity and visibility.* The plugin works with each user's own UKG sign-in. According to the listing, "You see only what your UKG permissions allow." The list of readable people data therefore describes what UKG Bryte is able to read, while the permissions attached to a person's UKG account decide how much of it that person sees in Claude.